A museum's web developer wants her agent to find every Markdown exhibit description in one folder of a large project, and she wants her dashboard to show how many turned up and how long the search took.

Finding files by name is the job of the `Glob` tool in the Claude Agent SDK for Python. Its `pattern` input is a string holding the glob pattern (a wildcard file-name pattern) to match files against. The optional `path` sets the directory to search and defaults to the current working directory.

```python
{
    "pattern": "*.md",
    "path": "/srv/museum/exhibits",
}
```

For the dashboard, the output gives `filenames`, the list of matching paths; `durationMs`, the search time in milliseconds; and `numFiles`, the number of paths returned. That last number is counted after any truncation, so it can be smaller than the number of files that match.